The Spark plugin, which connects Claude to a user's email, calendars, meetings and contacts, lists 19 tools in the Claude marketplace. In listed order they are `accounts`, `folders`, `emails`, `search`, `thread`, `attachment`, `events`, `event`, `availability`, `contacts`, `team`, `meetings`, `meeting`, `templates`, `template`, `draft`, `comment`, `action` and `contact-action`. Three names appear in both plural and singular form as separate tools: events, meetings and templates.